**How workspace limits relate to organization limits on Claude Platform**

An organization on Claude Platform can divide its Claude API usage into workspaces, for example one for each team or environment. Each workspace can carry custom spend limits and rate limits. Their purpose is to guard against overuse and to share the organization's capacity fairly among the workspaces.

The relationship between the two levels runs in one direction. A workspace limit can hold that workspace under the organization's limit, but it has no power to lift the organization's limit. Three consequences follow.

First, a workspace with no limits of its own has limits that match the organization's.

Second, the organization-wide limits stay in force regardless of what the workspace limits total. Suppose Development, Staging and Production each receive a requests-per-minute limit, and the three numbers together exceed the organization's limit. The organization's limit still applies to their traffic.

Third, an oversized value has no extra effect. The Rate Limits API, which reads current organization and workspace rate limits and sets workspace rate limits from code, will store a workspace limit that is above the organization's. Enforcement then uses whichever of the two is lower.

Workspace rate limits come in three measures: requests per minute, input tokens per minute and output tokens per minute. An administrator who prefers the Claude Console to the API opens the Rate limits page at `platform.claude.com/spending/rate-limits`, picks the workspace in the **Workspace** dropdown menu, and clicks **Edit** beside the model whose limit should change.